**`src/lib/transcript.ts` in the road trip planner**

`src/lib/transcript.ts` holds the fold that converts a Claude Managed Agents session's event log into renderable turns in Anthropic's road trip planner quickstart (`managed-agents/roadtrip-planner` in anthropics/claude-quickstarts). There is only one such fold. It runs over hydrated history, meaning the events fetched from the log, and also over the live event array. As a result a reload renders what streaming rendered, turn stats included.